**Q: None of the Claude Code example settings files is quite what I need. Can I combine pieces from a few of them?**

A: Combining them is what the README in the `examples/settings` folder of anthropics/claude-code suggests: consider merging snippets of the examples to reach your desired configuration. For instance, `settings-strict.json` makes the Bash tool require approval, while `settings-bash-sandbox.json` requires Bash to run inside a sandbox, so you would draw on both files to get both restrictions. Check the result after merging, because Claude Code settings files must be valid JSON. The examples are community-maintained snippets that may be unsupported or incorrect, and the correctness of the merged file is your responsibility.